# Who does what when Claude requests are processed in bulk

Polling for status and fetching results are the developer's jobs in Claude batch processing, and the fetch comes only after processing has ended for every request. The earlier work belongs to the system: on receiving a group of Messages requests, it creates a Message Batch from them, then runs that batch asynchronously, handling each request on its own. This create, process and poll-then-retrieve sequence is how the Message Batches API operates.